# Briefing: Cost and Efficiency Work with the CircleCI Connector

**Subject.** The CircleCI connector, listed on the Claude marketplace at claude.com/marketplace/plugins/circleci, is offered for managing CI/CD (continuous integration and delivery) pipelines, debugging failed builds and optimizing test suites from inside Claude, without a terminal. This briefing covers the parts of it that reach beyond a single failed run.

**Right-sizing compute.** The listing says that Claude can identify underused resource classes. The purpose is to help the user right-size compute, meaning match it to what builds need, and so control costs.

**Analyzing consumption.** Pulling usage data for cost and consumption analysis is one of the day-to-day project management tasks that the CircleCI MCP (Model Context Protocol) Server supports. The tool list has an entry named `download_usage_data`.

**Tracking versions.** The other day-to-day task in the listing is checking component versions across a fleet.

**Retrieving build outputs.** Artifacts are the outputs that builds produce. Claude can list them, so that a user can retrieve build outputs without hunting through the CircleCI UI.

**Size of the tool set.** The connector lists 24 tools altogether. Most concern runs, workflows, jobs and deployments. Five stand apart from those groups: the `download_usage_data` tool already mentioned, plus `get_me`, `get_orb`, `get_orb_source` and `validate_config`.